**I was going to reconcile our Claude invoice against the monthly spend each member sees in their settings. Will those match?**

Don't count on it. For a member on a usage-based Claude Enterprise seat, the spend this month and daily spend figures in Settings > Usage measure usage as it counts toward that member's spend limit. They are not billed amounts, so they can differ from what appears on the organization's invoice.

Treat them as a gauge of how near a member is to their limit. For invoice work, use Analytics chat, the Analytics API, or a spend report exported from the analytics dashboard, which should closely match the invoice. Spend grouped by project tag may not match.